**Delivery health fields and `updated_at` (Claude API telemetry destinations)**

The delivery health fields of a Claude API telemetry destination, held in `TelemetryDestinationDeliveryHealth` and `TelemetryDestinationSignalDeliveryHealth`, record the most recent delivery results for a registered OpenTelemetry destination. Two rules describe how they relate to the rest of the destination. First, changes to the destination's configuration or state don't reset these fields. Second, changes to these fields don't change the destination's `updated_at`.